# How to generate and run SQL from a few-shot prompt with the Claude API in Python

These steps follow the Claude Cookbook guide "Text to SQL with Claude" (September 23, 2024), which uses the Anthropic Python SDK and a SQLite database of employees and departments.

**Step 1: Build the prompt.** A few-shot prompt teaches by sample question/SQL pairs. The guide's `generate_prompt_with_examples(schema, query)` opens with "You are an AI assistant that converts natural language queries into SQL." The schema follows in `<schema>` tags, then the pairs in `<examples>` tags, then the question in `<query>` tags. The last line reads "Provide only the SQL query in your response, enclosed within <sql> tags."

**Step 2: Define the helpers.**

```python
import sqlite3
import pandas as pd
from anthropic import Anthropic

client = Anthropic()
MODEL_NAME = "claude-sonnet-5-5"
DATABASE_PATH = "data/data.db"

def generate_sql(prompt):
    response = client.messages.create(
        model=MODEL_NAME,
        max_tokens=1000,
        messages=[{"role": "user", "content": prompt}],
    )
    return "".join(block.text for block in response.content if block.type == "text").strip()

def run_sql(sql):
    conn = sqlite3.connect(DATABASE_PATH)
    result = pd.read_sql_query(sql, conn)
    conn.close()
    return result
```

**Step 3: Extract the query and execute it.** Because the prompt requests `<sql>` tags, two string splits isolate the statement. Here `prompt` is the string built in step 1.

```python
result = generate_sql(prompt)
sql = result.split("<sql>")[1].split("</sql>")[0].strip()
result = run_sql(sql)
```

**Step 4: Check the output.** For "What are the names and salaries of employees in the Marketing department?", the notebook (model set to `claude-sonnet-5-5`) records `SELECT e.name, e.salary FROM employees e JOIN departments d ON e.department_id = d.id WHERE d.name = 'Marketing';`. Running it returned 20 rows of names and salaries.

**Step 5 (optional): Add sample rows.** The guide names one more technique that may be worth exploring: include a few rows of real data alongside the schema. Those rows may tell Claude more about how the data is structured and what it contains. The guide offers this as a suggestion, with no test result attached.